**How to Govern Data Before Giving Employees an Agent: Cyera's Method**

The cybersecurity company Cyera prepared its data before releasing Claude Cowork to about 1,500 employees. The steps below restate what it did, as reported in Anthropic's case study.

1. **Provide a sanctioned place to use AI.** Joe Tustin, Cyera's Principal Technologist for Applied AI, warned that refusing AI pushes employees to use it by themselves, completely outside the company network. "If you're worried about shadow AI, you need to give them a sandbox environment to test in," he said. Shadow AI means AI tools that employees use without their security team's oversight.

2. **Map the systems.** Ahead of rollout, Cyera ran data-mapping exercises to determine what Claude would connect to, where production data sat, and how observability would be maintained.

3. **Involve the owners.** For every connected system, the team worked with its system and business owners on intended uses, needed data and Claude's means of access. Tustin called this "a huge unlock."

4. **Re-scope permissions.** In an exercise Tustin calls "Cyera on Cyera," the company used its own platform to map who could reach which Snowflake tables, then re-scoped permissions where needed. The step matters because agents can use whatever their permissions allow, while Cyera's research across 2.4 million workers found employees typically access only 4% of the data they are granted.

5. **Make the governed data usable.** Cyera's data engineering team built a semantic layer on Snowflake, consisting of 40 documented tables organized by department. A built-in skill on company-specific definitions and conventions accompanied it. On this basis Cyera opened self-service data analytics to the whole company through Claude.